The cost of delegation in Claude Managed Agents multiagent sessions (beta) has two parts: a round-trip between the coordinator agent and the subagent, and a re-briefing. The briefing is unavoidable because a subagent sees none of the coordinator's conversation. Both parts are paid on every delegation, whatever the size of the job. For a small single-step task, such as renaming one variable, that overhead makes delegating a poor fit.